`computer_toolset_20260801` is the most recent shape of Anthropic's computer use tool, according to the Anthropic Computer Use Demo README. It declares the computer tool as a toolset, which means a single nameless entry in `tools[]` that declares one member tool for each computer action, such as `left_click` or `screenshot`. The toolset requires no `anthropic-beta` header.